Two machines at a veterinary supplier get tokens from the same Okta server: an order-note drafter and a label printer. Only the drafter should be able to call Claude.

A federation rule handles this in Workload Identity Federation (WIF), where an Okta JWT is exchanged for a short-lived Claude API access token. The rule matches the token's `sub` claim, which for an Okta service app is its Client ID, through `subject_prefix`:

```json
{
  "name": "okta-pipeline",
  "issuer_id": "fdis_...",
  "match": {
    "subject_prefix": "0oa1b2c3d4e5f6g7h8i9",
    "audience": "https://api.anthropic.com"
  },
  "target": { "type": "service_account", "service_account_id": "svac_..." },
  "workspace_id": "wrkspc_...",
  "oauth_scope": "workspace:developer",
  "token_lifetime_seconds": 600
}
```

The developer puts the drafter's Client ID in `subject_prefix`. `issuer_id` points to the federation issuer registered for Okta, and `target` names the Anthropic service account. This example also sets a workspace, the `workspace:developer` scope and a 600-second token lifetime. The values can be entered in the Claude Console wizard or sent to the Admin API.